Before a Friday review, Grace, a machine learning engineer at a media company, needs two things. She has to look up how a feature is officially documented, and she needs summary numbers on how her agent has been performing.

The MLflow Skills plugin for Claude Code has a prompt for each. To query the official MLflow documentation, she writes "search MLflow docs for [topic]", replacing the bracketed word with the subject she wants to read about. To fetch aggregated performance data, she writes "query my MLflow metrics".

The two prompts draw on different material: the first goes to MLflow's official documentation, and the second returns aggregated data from her own metrics. Both are part of the same plugin, which requires MLflow 3.8+.